Email drafts for a gym's membership campaigns worked on Claude Opus 4.5 until a developer tidied the starter text from `Subject:` to `Subject: `, with a trailing space. Requests now return a 400 error.

The starter text is a prefill, the `assistant` message placed last in `messages`. On Claude 4.5 and earlier models, the Claude Messages API rejects a prefill that ends with whitespace, so removing the space fixes the call:

```python
{"role": "assistant", "content": "Subject: "}  # 400 error
{"role": "assistant", "content": "Subject:"}   # no trailing whitespace
```

A second combination fails with the same status on those models: a prefill in a request that also sets `output_config.format`, the setting for structured outputs. If the gym later wants schema-shaped JSON, the prefill has to go. To tell the two failures apart, read the `message` in the 400 error, which states the cause.